`sshTransport` and `sshClientPath` determine which SSH client Claude Desktop uses. When a device with a managed profile or registry policy moves to an Enterprise Admin Console organization, both keys take the console's values, and a key that the console leaves unset takes its default. At a launch, no client is pinned until the app downloads the console's configuration. During that time, Windows devices use the built-in SSH client, and macOS and Linux devices use their OpenSSH client, whatever the console sets.